On his first day, new hire Kwame follows a teammate's advice to have Claude Code draft trusted-infrastructure entries for auto mode's classifier. He types the command and gets `Unknown command: /auto-mode-setup`.

There are three causes to check:

* **First session after an install or upgrade**: start a new session. Some setups lack the command in later sessions too.
* **Outdated version**: run `claude --version` and update if it's below the plan's minimum. Pro, Max, Ultra, and Team need v2.1.228 (v2.1.233 on native Windows). Enterprise and Claude Console API keys need v2.1.283.
* **Telemetry off, a third-party provider, or Claude apps gateway**: before v2.1.304, the command isn't available in sessions where feature-flag fetching is off. Updating to v2.1.304 or later resolves that.

Kwame installed Claude Code minutes ago, so a new session is his first step.